The `onboarded` flag returned by `get_user_details` says whether HubSpot's guided setup ran. It does not say whether the portal holds any data. For that reason, the `crm-autopilot` skill in Anthropic's small-business plugin warns Claude not to use it as the test for an empty HubSpot portal. A portal full of contacts can still report:

```
onboarded: false
```

The skill has Claude check the contact and deal counts instead.